**Q: I assume that keeping tabs on rivals, in the competitive-brief skill, just means watching their product releases. Is that all it covers?**

No, releases are one of seven things. The competitive-brief skill in Anthropic's product-management plugin lists these competitive movements to track over time:

1. Product launches and feature releases, found in changelogs, blog posts and press releases
2. Pricing and packaging changes
3. Funding rounds and acquisitions
4. Key hires and job postings, which signal strategic direction
5. Customer wins and losses, especially your own
6. Analyst and review coverage
7. Partnership announcements

Most of the list concerns business moves and outside signals, so watching only a competitor's changelog would cover just part of the first item.